An invoice-extraction service asks for schema-shaped JSON and has backup models configured. Some requests are accepted without complaint and then end in a refusal with no second try.

Server-side fallback, the Claude API beta (header `server-side-fallback-2026-07-01`) that retries refusals on another model, has limits with structured outputs and strict tool use. They apply when the requested model or a fallback model is later than Claude 5.5. Streaming or not, two cases can end without another attempt:

- The refusal follows output that didn't match the schema.
- The requested model accepts the schema, but the API can't enforce it on the fallback model.

The second case arises, for example, from a keyword outside JSON Schema, or from exceeding that model's schema limits, which are stricter on Claude 5.5 and earlier models. The API doesn't reject such requests up front, so the service must handle a final refusal itself.